**What does Claude Code tell Claude about my git repo without me asking?**

*I noticed Claude already knew my branch name before I said anything. Where does that come from?*

Claude Code supplies two pieces of git context by default. The first is a set of built-in instructions on how to write commits and pull requests, which sits in the Bash tool's description. The second is a git status snapshot, read when a conversation starts. It holds the current branch, the main branch, your git `user.name` value, the output of `git status`, and recent commits. The snapshot is where your branch name came from.

Both pieces are governed by the `includeGitInstructions` setting, which defaults to `true`. Cloud sessions never include the snapshot, and `-p` or Agent SDK sessions that replace the system prompt start without it.